**Q: I was told any edit to an earlier turn always returns a 400 under preserved thinking. True?**

Not always. Preserved thinking is the check that a replayed `thinking` block's `signature` matches the conversation before it. When a request leaves the behavior field unset (the one that takes `drop_block` or `error`), it can come back with no error at all: no 400 and no dropped blocks. The exception is where enforcement is the default, which covers the 5.6 models, Claude Fable 5.2, Claude Mythos 5.2 and, on the Claude API, Vertex and Foundry, Claude Mythos 5.1. There, sending the check's header alone, with the field unset, still gets the 400. The Message Batches API differs in never failing an item while the field is unset.